**Can I ask Claude's Usage and Cost Analytics API for 15-minute or weekly intervals? Also, will "daily" follow my local midnight?**

Neither interval is among the accepted values. In this beta API, the optional `time_bucket_width` parameter takes `1m` (minute), `1h` (hour), or `1d` (day), and the buckets are in UTC, so a day runs from one UTC midnight to the next. Setting it splits each combination of your grouped dimensions by bucket, and each row's `starting_at` and `ending_at` become that bucket's bounds. With the Python SDK:

```python
import anthropic

client = anthropic.Anthropic()

rows = client.beta.organization.analytics.usage.list(
    starting_at="2026-09-01T00:00:00Z",
    ending_at="2026-09-02T00:00:00Z",
    time_bucket_width="1h",
    group_by=["model"],
)

for row in rows:
    print(row.starting_at, row.group.model, row.usage.total_tokens)
```

Each row here covers one model for one UTC hour.